**ClaudeModel(id:capabilities:)**

`ClaudeModel(id:capabilities:)` builds a model identifier for an ID that `ClaudeForFoundationModels`, Anthropic's beta Swift package for Apple's Foundation Models framework, doesn't have compiled in yet. The `capabilities` argument declares what the model accepts:

```swift
let model = ClaudeModel(
  id: "claude-experimental-x",
  capabilities: .init(effortLevels: [.low, .high], structuredOutput: true)
)
ClaudeLanguageModel(name: model, auth: auth)
```

This example declares the `low` and `high` effort levels and structured output, and `auth` stands for your credential. The package chooses request fields from the declaration, since a field that the model rejects causes a hard error.